**Two background sessions, one conversation**

A stopped Claude Code background session can't be opened while another background session has its saved conversation open. There are two ways forward: carry on in the session that is running, or stop it and retry the one you wanted. Background sessions are the conversations listed in agent view, a research-preview feature, that run without a terminal attached. Whether you try from agent view or with `claude attach`, the conflict is reported as `This conversation is already open in another running Claude session`.